Fallback credit supports ten models: `claude-fable-5`, `claude-fable-5-1`, `claude-fable-5-2`, `claude-mythos-5-1`, `claude-mythos-5-2`, `claude-opus-5`, `claude-opus-5-5`, `claude-opus-5-6`, `claude-sonnet-5-5` and `claude-sonnet-5-6`. The feature is a Claude Messages API beta, turned on with `fallback-credit-2026-07-01`. It returns a token with a refusal, and a retry that sends the token to a permitted fallback model is billed as if the conversation had been on that model from the start.